A teacher who runs online language classes wants her small app to take over the whole meeting view with custom visuals instead of sitting in a side panel. Her developer needs to know what the app must declare first.

The in-meeting apps guide in the partner-built Zoom plugin (GitHub repository anthropics/knowledge-work-plugins) uses the Layers API for this. The guide describes the Layers API as the way to build immersive experiences, and its table of app types lists the immersive app as "Full-screen Layers API". The example imports `zoomSdk` from `@zoom/appssdk` and calls `config` with two capabilities, `runRenderingContext` and `clearRenderingContext`, which are the calls the app later uses to enter and leave Layers mode:

```javascript
import zoomSdk from '@zoom/appssdk';

await zoomSdk.config({
  capabilities: ['runRenderingContext', 'clearRenderingContext']
});
```